**Comparing the three tools behind `/analyze-swap-curve`**

The `/analyze-swap-curve` command of the partner-built LSEG Financial Analytics Plugin (anthropics/financial-services on GitHub) relies on three LSEG tools, for swap pricing, interest rate curves and inflation curves. Each tool is used in two stages, but the stages have different names and serve different ends.

| Tool | First stage | Second stage | Role in the analysis |
|---|---|---|---|
| `ir_swap` | list mode | price mode | swap templates, then the swap curve |
| `interest_rate_curve` | list | calculate | government curve overlay |
| `inflation_curve` | search | calculate | real rate decomposition |

In list mode, `ir_swap` receives the currency and, optionally, the reference rate index. Claude is told to pull three things from the result: the template references that are available, details of the index, and the conventions.

The other two tools each supply a figure that is subtracted from the swap rate at every tenor, meaning every maturity point on the curve. For the government overlay, `interest_rate_curve` is called for the same currency as the swaps, and the swap spread is the swap rate minus the government yield. For the real rate step, `inflation_curve` is called for that currency, and the real swap rate is the nominal swap rate minus the inflation breakeven. One visible difference is the opening call, since the interest rate curve tool begins with list and the inflation curve tool begins with search.

Domain knowledge on curve analysis and trade construction sits outside these tools, in the swap-curve-strategy skill that the command refers to.